**An error when scheduling compaction on a tool runner (Anthropic TypeScript SDK)**

If scheduling a compaction throws on a runner from `anthropic.beta.messages.toolRunner()`, or updating params throws while one is pending, look at `context_management`. The runner refuses to mix a scheduled compaction (beta `compact-2026-09-04`) with an edit whose type matches `compact_*`. Having the edit first causes `compactBeforeNextTurn()` to throw, and scheduling first causes `setMessagesParams()` to throw when it adds the edit.